**Claude apps gateway during a Claude Enterprise migration**

A Claude apps gateway should stay in service while an organization migrates Claude Desktop from a cloud provider to Claude Enterprise. Keep it running until two conditions are both met: every user has migrated, and Claude Code no longer uses the gateway on any computer. Stopping Claude Code from using the gateway is its own step, done through Claude Code's managed settings.